For each of forty recorded sessions, the maker of a language-practice tutor on Claude Haiku 5.5 wants three answers: when reasoning first went missing, how much was lost, and what kind of change was involved. He has been reading raw responses by hand.

The probe script for preserved thinking (the Claude API check that invalidates `thinking` blocks after an edited earlier turn) produces that summary. It replays captures with `drop_block`, one conversation per file:

```text
python3 shared/preserved-thinking-migration/drop_block_probe.py captures/ --yes --json probe.json
```

The probe identifies each dropped block by its signature, so a block that moves is not counted twice, and it keeps the path in the record. Per conversation it reports `first_break_turn`, `distinct_dropped_blocks` (the turns of reasoning the conversation lost) and the patterns seen. Every replayed request is billed, and nothing is sent without `--yes`.